Parsing a webhook payload into an object and serializing it again is a step to avoid before verifying a Claude Managed Agents webhook in Java. Verification needs the original body that arrived with the request, so a handler keeps that raw value (`rawBody` below). In the Anthropic Java SDK it goes to `UnwrapWebhookParams.builder().body(...)`, and the finished params go to the beta method `unwrap`.

```java
var params = UnwrapWebhookParams.builder()
    .body(rawBody)
    .headers(Headers.builder().putAll(requestHeaders).build())
    .build();
var webhookEvent = client.beta().webhooks().unwrap(params);
```